**Phase 3 of earnings-preview-single: Competitor Analysis**

Competitor Analysis is Phase 3 of `earnings-preview-single`, the single-company earnings preview skill in the S&P Global plugin of the anthropics/financial-services repository. It starts by telling Claude to retrieve the subject company's competitors through `get_competitors_from_identifiers`, using this setting:

```
competitor_source="all"
```

From the returned names, Claude selects the top 5-7 most relevant public competitors. Those peers and the subject company are then the set for which market and earnings data is gathered.